**I set our Cloud Storage bucket with the data controls API, but EFS doesn't seem to be using it. Did I miss a step?**

Check whether you opted the project in. Setting a bucket through the data controls API is only one part of the job: Enterprise Frontier Safeguards (EFS) on Google Cloud's Agent Platform leaves the bucket unused until the Google Cloud project has been opted in. The opt-in procedure is described in the setup guide from your Anthropic account team. Both EFS and the data controls API, which you call on the Claude API, are in beta. Remember too that EFS covers only the endpoints and models that the guide lists, and never batch prediction.